**A click at x=1500 on a 1280-pixel viewport**

Imagine the viewport is 1280 pixels wide and this call arrives:

```json
{
  "type": "tool_use",
  "id": "toolu_01FkP8rTz6uYh2mNq4LsXw7v",
  "name": "left_click",
  "toolset_name": "browser",
  "input": { "target": { "type": "coordinate", "x": 1500, "y": 200 } }
}
```

The point is outside the page area, and the Claude API will not have stopped it. Bounds on inputs and conventions for outputs are only stated to Claude. Catching the bad coordinate, and following the conventions for each result, falls to the executor that your application supplies for the browser use tool (`browser_toolset_20260801`).